`sevt_`, `wrun_` and `wrph_` are the ID prefixes seen in the example events of a workflow run (one execution of an agent-written program) in Claude Managed Agents (beta). An event's own `id` starts with `sevt_`, as in `sevt_01abc...`. The `workflow_run_id` starts with `wrun_`, as in `wrun_01J8XkN5uT3vHpLqRfWdY2`, and a phase ID starts with `wrph_`, as in `wrph_01Kd3a1f3`. Each of the example events also has a `processed_at` timestamp, such as `"2026-10-09T14:01:45Z"`.